A corporate development lead built an acquisition overview over several weeks and now needs new target financials swapped in. He worries about overwritten work and wants a chance to stop or redirect the update.

The deck-refresh skill, in the pitch-agent plugin of Anthropic's anthropics/financial-services repository, shares that concern. It calls the update "a destructive operation on a deck someone spent time on." For that reason, Phase 3 has Claude show the full change list, formatted so it can be scanned, before editing a single thing.

Claude then asks for approval with the `ask_user_question` tool and offers three options: proceed as shown, proceed but skip the flagged items, or revise the mapping first. Flagged items are figures outside his old-to-new mapping that may have been derived from a changing number. If he spots a wrong pairing in the list, the third option lets him correct it while the deck is still unedited.